**Q: Our network team wants to block claude.ai and anthropic.com outright. Surely that kills Claude for Government?**

Not the core service. Sign-in, configuration, and model inference in Claude for Government use no hosts under either domain, so blocking `*.claude.ai` and `*.anthropic.com` leaves sign-in and inference working.

The block has costs, though. Automatic updates of Claude Desktop use hosts under these domains, so an agency that blocks them has to distribute updates itself. Blocking `*.claude.ai` also blocks `downloads.claude.ai`. On devices set up with the standard installer, that keeps Chat, Cowork, and Code from starting unless the app has already downloaded the components they need. On Claude Desktop versions earlier than 1.37937.0, web fetch in Code sessions also fails where `api.anthropic.com` is blocked.